**Decision guide: keeping track of marketing work with Claude Tag**

A marketing team in Slack might want a regular view of campaign numbers, of CRM records or of incoming requests. Each need points to a different part of Claude Tag.

**If the team checks the same campaign numbers every week,** use a metrics digest, a scheduled post of those numbers. It requires a data warehouse connection such as BigQuery or Snowflake, which runs the queries behind the digest.

**If the question concerns individual contacts, leads or deals,** the channel needs a go-to-market connection such as HubSpot or Salesforce. That connection lets Claude read CRM records, so a discussion about prospects can be settled from the records.

**If the goal is to edit HubSpot records,** these prompts won't do it. The HubSpot connection is created with read scopes, which means Claude pulls records and makes no changes to them.

**If the team wants requests in an intake channel answered on arrival,** save a standing role, an instruction kept in channel memory. A role phrased as "when someone tags you on a request" covers the requests that tag Claude.

**If requests also arrive without a tag,** add the Triage requests recipe. Its weekly rollup sweeps posts that never tagged Claude as well.

| Need | Use |
| :- | :- |
| Weekly campaign metrics | Data warehouse connection |
| Contacts, leads, deals | Go-to-market connection |
| Tagged intake requests | Standing role in channel memory |
| Untagged intake posts | Triage requests weekly rollup |